Coverage under Linked billing, the Claude API beta for charging usage to a customer's own Claude organization, stops in two cases. One is a request to an endpoint that can't bill a customer, such as Message Batches or Claude Managed Agents. The other is a customer whose organization can't be billed this way, such as one billed through a cloud marketplace (AWS, Google Cloud, or Azure). The developer serves these requests by sending them as ones the developer pays for.